Archive Tunnel Certificate, in the Claude API's research-preview Tunnels API (header `anthropic-beta: mcp-tunnels-2026-06-22`), answers a successful call with status 200 and a JSON object of seven fields: `id`, `archived_at`, `created_at`, `expires_at`, `fingerprint`, `tunnel_id` and `type`. The three fields ending in `_at` hold timestamps, and `type` is `"tunnel_certificate"`. An example body with placeholder values:

```json
{
  "id": "id",
  "archived_at": "2019-12-27T18:11:19.117Z",
  "created_at": "2019-12-27T18:11:19.117Z",
  "expires_at": "2019-12-27T18:11:19.117Z",
  "fingerprint": "fingerprint",
  "tunnel_id": "tunnel_id",
  "type": "tunnel_certificate"
}
```